A data engineer has pasted every reference table and helper routine she owns into the one file her agent reads before starting work. The file is now enormous, and the agent also writes the same fetch code from scratch each time it runs.

The Warp team advises keeping skills small and using progressive disclosure. A skill is a file that encodes knowledge for an agent, and according to Warp's tips published on claude.com on August 26, 2026, a good one isn't large: it references resource files and scripts rather than dumping everything into context at once. Bundling a script with a skill is itself a best practice, because the agent then avoids writing fresh code on every run. Warp's "update triage" agent shows this: it ran a Python script bundled with its skill to pull recent GitHub issues carrying feedback.